About 50 sub-transactions is the approximate size below which a group rarely justifies a TRES Finance rollup rule, a rule that collapses repetitive sub-transactions into one daily or monthly entry. The group in question shares a wallet, asset key, platform and direction. The figure is approximate and worded as "rarely worth a rule", and it is guidance from tres-rollup-rules, a skill in the TRES Finance plugin for Claude Code.